Priya leads a small team that builds Windows desktop software, and before she lets anyone add a plugin to Claude she wants to know who made it and whether anyone has checked that maker's identity. The plugin her developers asked for is Dx Winforms, a set of skills for DevExpress WinForms in the Claude marketplace.

Its listing answers both questions. Dx Winforms is made by DevExpress, and it carries the Verified developer tier. Verified plugins come from developers whose identity Anthropic has verified, so the label is a statement about the identity of the developer. The listing files the plugin under two categories, Engineering and Code. Once Priya approves, a developer uses the "Add to Claude" button on the Dx Winforms marketplace page.